**Linking your own live app from its owning organization**

A developer whose sole Claude organization owns a live app gets an approval page with no organization on it when trying to link that app through linked billing, a Claude Platform OAuth beta feature. The page is equally empty for someone whose organizations are all ineligible kinds, when the sent user profile is linked to an organization the person can't approve for, or when the person has no Admin or Billing role anywhere. Returning to the app yields `access_denied`, although the linked-profile case may surface as `user_profile_already_linked`.